Sorting through a kayak-rental booking bot's request code, a developer finds two things that alter what was already sent to Claude Fable 5.2. One is a lossy conversion of saved messages through the app's own types, which nobody intended. The other refreshes the current time in the system prompt, which the product needs.

Both break preserved thinking on the Claude API, which invalidates every `thinking` block after an edit to earlier content, but they get different treatment. Accidental edits are simply removed, so the lossy conversion goes. Deliberate edits are re-expressed in an append-only form, the same shapes that Anthropic's own agent products use. For the time, the system prompt is rendered once, stored with the conversation and resent byte for byte. The time moves to the first user turn, and later changes arrive as newly appended messages.